**Knowing how much credit remains and when it runs out**

A budget officer keeps a spreadsheet for her agency's Claude for Government organization. She subtracts the amount in each alert email from the total and keeps a calendar reminder for when credit might lapse.

Two changes in release 2026.11.10.1 cover that work. Spend alerts, both the banner and the email, were changed to say how much credit is left instead of how much was used. She should read the figure in an alert as the remaining amount, since subtracting it as if it were spend would give a wrong balance.

The release also added a note beside the credit balance on the organization's **Billing** and **Analytics** pages. Starting 30 days before credit expires, the note says how much expires and when, so she can look up the amount and date on either page.